A systems administrator at a retail chain hears that a product team wants to run long-lived AI agents. Her first questions are practical ones: how will she decide what an agent is allowed to reach, how will she see what it did, and must she learn a new set of tools to do so?

If the team uses Claude Managed Agents for Amazon Bedrock, the answer is the tooling she already works with. Anthropic says teams can build with Claude Managed Agents under the AWS governance controls they already use. It names two: IAM, to manage agent access, and CloudTrail, to log activity. Her access question therefore maps to IAM and her visibility question to CloudTrail. AWS operates the service, which was in public preview when Anthropic announced it at re:Invent.